The eval for a museum's Claude-written exhibit guide records factual accuracy, reading level, cost and response time. The developer wants accuracy higher and worries that the other three numbers will either be ignored or compete for attention.

An eval hill-climb handles this with guardrails. In the `/claude-api hillclimb` loop, which edits the app and re-scores it on a fixed eval each round, the chosen goal names one target. Every other recorded metric becomes a guardrail: a constraint that it must not regress outside noise, meaning beyond the eval's normal measurement wobble. The loop doesn't try to improve a guardrail metric.

With accuracy as the target, a prompt edit that leaves cost, reading level and response time flat is acceptable. An edit that lifts accuracy while making responses slower by more than noise violates a guardrail. No round is spent on making the guide cheaper or faster.